Two credentials in one environment lead to a predictable result: the API key is the one that gets sent. The `ant` CLI behaves this way, and so does every Anthropic SDK from Python to Rust. That's the wrong credential for Claude Platform's Enterprise Frontier Safeguards (beta) customer-owned storage requests, which call for an `org:admin` access token. When you run a Google Cloud Storage setup script on a machine that already has an API key configured, keep the token in `ANTHROPIC_AUTH_TOKEN` and remove the variable that overrides it, `ANTHROPIC_API_KEY`.